During code review of a newsroom's market-data bot, an editor read this Claude tool definition and asked which exchanges, which currency, and whether dividends were included:

```json
{
  "name": "get_stock_price",
  "description": "Gets the stock price for a ticker.",
  "input_schema": {
    "type": "object",
    "properties": {"ticker": {"type": "string"}},
    "required": ["ticker"]
  }
}
```

The definition is too brief, and `ticker` has no `description`, so Claude is left with many open questions about behavior and usage. On the Claude API, detailed descriptions are the most important factor in tool performance. A good one says what the tool does, when to use it, what data it returns and what `ticker` means.

The rewrite should state that the tool returns the latest trade price in USD for a valid symbol on a major US exchange like NYSE or NASDAQ, applies to current-price questions, and provides nothing else. Describe `ticker` as "The stock ticker symbol, e.g. AAPL for Apple Inc."